# Before, during and after: a first experiment with workflow runs

A developer sets aside an afternoon to try dynamic workflows in Claude Managed Agents. The feature lets an agent write a workflow, a program that runs many agents and merges what they return, and start a workflow run to execute it. Three availability facts shape the afternoon, one at each stage.

**Before: choosing a platform.** The developer has access to more than one platform and compares them. Support is the same on the Claude API, Claude Platform on AWS, and Claude Models on Google Cloud (Anthropic managed). On each, dynamic workflows come through the Managed Agents API, carry beta status, and cover all models. Availability gives no reason to prefer one, so the developer stays with the platform already in use.

**During: sending requests.** The requests carry the beta header `managed-agents-2026-04-01`. Beta headers are how Claude Platform opens experimental features and new model capabilities to developers ahead of their arrival in the standard API. Since dynamic workflows are in beta on every model, the header is required regardless of which model the agent runs on. The developer also turns on the `workflows` setting in the agent's `multiagent` block (`Workflows` and `Multiagent` in the C# and Go SDKs), describes the task, and follows the run on the session's event stream.

**After: what remains.** The run finishes, and the session's transcript is still there. Managed Agents sessions are stateful resources, and their transcripts persist until you delete them, including for sessions that used dynamic workflows. If the developer wants the experiment's transcript gone, the developer has to delete it.